`client.Beta.Environments.Create` creates a Managed Agents (beta) environment in the Anthropic C# SDK. Passing a `BetaCloudConfigParams` as `Config` makes it a cloud environment, and setting `Networking` to a `BetaLimitedNetworkParams` gives it limited networking. The returned object has an `ID`, which sessions use to refer to the environment.

```csharp
using Anthropic.Models.Beta.Environments;

var environment = await client.Beta.Environments.Create(new()
{
    Name = "my-dev-env",
    Config = new BetaCloudConfigParams { Networking = new BetaLimitedNetworkParams() },
});
```